A text file that exceeds the Read tool's usual size limits can be read in a single call in Claude Code 2.1.296, under two conditions: Claude needs the entire file, and there is room in the context. The option that permits this is `allow_large`. For requests that come back overloaded with a 529, the release lets users lengthen the longest backoff delay between retries by setting the environment variable `CLAUDE_CODE_OVERLOADED_RETRY_MAX_DELAY_MS`.